`ZOOM_ZAK` is the host authorization token in the Android Meeting SDK environment variables reference of the Zoom plugin, a partner-built Claude plugin in Anthropic's knowledge-work-plugins repository. The reference lists its requirement as "Host start", so it is needed when starting a meeting as host. The token is obtained through the Zoom REST API token flow.